Can an operator stop an agent on self-hosted Claude Managed Agents from following skills that were committed to a repository? The available switch only stops the server from telling the agent to look in `.claude/skills`. With it off, an agent that lists the files in the repository can still discover a skill and act on it, so people who can commit there can still instruct the agent. The switch is `git.repository_skills`, environment variable `CMA_GIT__REPOSITORY_SKILLS`, and it stays `true` unless set to `false`.